**Did the Claude API kill temperature entirely?**

My Python client (`anthropic` 1.x) no longer takes `temperature`, so I told my team the API dropped sampling controls. A colleague says that's too broad.

**Answer:** Your colleague is right: the SDK signature and the API version are separate layers. The 1.x SDK removed `temperature`, `top_p` and `top_k` from its method signatures, but API version `2023-06-01`, which 1.x sends, still has them. On that version the outcome depends on the model. Claude Sonnet 4.6 accepts them, for instance, while Claude Opus 4.7 returns a 400.

API version `2026-10-21` is where your statement holds. That version, sent by the 2.x Python SDK, rejects all three parameters on every model.